Every result that Mei's recipe tool declares has to look like an object, even the one that is only a list of ingredient names. She invented a container field just to satisfy the earlier Model Context Protocol (MCP) rule that `outputSchema`, the schema describing a tool's result, be `type: "object"`.

In the TypeScript SDK reference implementation of MCP proposal SEP-2106 (created 2026-01-06), `outputSchema` may be any valid JSON Schema object. It can describe an array, a primitive, an object or a composition, so Mei can declare the list directly:

```json
{ "type": "array", "items": { "type": "string" } }
```

The schema itself is still a JSON Schema object; what it describes is no longer limited. If her server then returns an array or primitive as `structuredContent`, the result value, SEP-2106 requires it also to emit a `TextContent` block holding the serialized JSON for older clients.